**`null` clears a Claude Tag setting**

`null` inside the `settings` object tells the Claude Tag API (beta, Claude Enterprise only) to clear that setting, so the channel or workspace inherits it again:

```json
{"settings": {"guest_policy": null}}
```

The five settings missing from this request stay unchanged. Blank `instructions` are cleared too. Two cases follow their own rules: `reply_mode` and a restricted pool.